**HIPAA status of Claude's citations feature**

*I'm filling in a feature comparison table for the Claude API and I'm stuck on one cell. For the feature where Claude points to the passages it drew on, what should go in the HIPAA column?*

Put "Eligible." The feature is called citations: it grounds Claude's responses in documents that you supply and returns the exact passages supporting each claim. Citations are eligible for HIPAA readiness, and the applicable endpoint is `/v1/messages`. If your table also has a zero data retention column, the entry there differs slightly. Citations are eligible for zero data retention as well, but that status carries the note that restrictions apply to Covered Models, while the HIPAA status is listed simply as eligible.